Amara is adding argument suggestions to an editor plugin that acts as an MCP client. The connected server offers several prompts, and when a user starts filling in an argument, her request must say which prompt the argument belongs to.

The Model Context Protocol 2026-07-28 schema uses `PromptReference` to identify a prompt. It has a required `type` fixed to `"ref/prompt"`, a required `name` string and an optional `title` string. Amara places it in the `ref` field of the parameters of a `completion/complete` request, the request that asks a server for completion options. The relevant part of the parameters looks like this, with the required `_meta` field left out for brevity:

```json
{
  "ref": {"type": "ref/prompt", "name": "code_review"},
  "argument": {"name": "language", "value": "py"}
}
```